**What claude-docs does with document requests**

The claude-docs plugin, part of Anthropic's anthropics/claude-tag-plugins repository on GitHub, determines where certain writing requests end up. Once the plugin connects Claude to Claude Docs, a request for a document meant for other people goes to Claude Docs. A spec, a proposal and a write-up of a plan are all examples of that kind of document. When the doc is drafted, Claude gives the user its link.